**Q: I've got a task where a key needs to stay pressed for a while instead of being tapped once. Does Claude's computer toolset have anything for that, and is there a limit on how long?**

The `hold_key` action in the Claude Messages API computer toolset does this. Its input type, `ComputerHoldKeyInput`, has two fields. `text` is the key or key combination to hold, written in the same key syntax as the `key` action. `duration` is how long to hold it, measured in seconds, and its maximum is 300.

```json
{
  "text": "shift",
  "duration": 2
}
```

The call arrives as a `ComputerHoldKeyToolUseBlock` with `name: "hold_key"` and `toolset_name: "computer"`.